**Q: I've embedded a Zoom meeting in my web app with the full-page Client View. How do I find out when recording changes or someone shares their screen?**

In the Zoom Meeting SDK Web Client View, you subscribe through `inMeetingServiceListener` on `ZoomMtg`, the SDK's global singleton, passing an event name and a callback. The Client View skill in the Zoom plugin for Claude (in Anthropic's knowledge-work-plugins repository) lists three events for this. `onRecordingChange` reports recording status, `onShareContentChange` reports share content, and `receiveSharingChannelReady` fires when the sharing channel is ready. That last name has no `on` prefix.

```javascript
ZoomMtg.inMeetingServiceListener('onRecordingChange', (data) => {
  console.log('Recording status:', data);
});

ZoomMtg.inMeetingServiceListener('onShareContentChange', (data) => {
  console.log('Share content:', data);
});

ZoomMtg.inMeetingServiceListener('receiveSharingChannelReady', (data) => {
  console.log('Sharing channel ready:', data);
});
```